During an incident at a ticket-resale site, the on-call engineer switched off the credential behind the fraud-note summarizer, and an admin blocked new credentials across the organization. The alarm proved false, yet the old credential won't turn back on.

The API keys page in the Claude Console (`platform.claude.com/keys/api-keys`) has two ways to stop a Developer API key. **Delete** is permanent. **Disable** is reversible, and **Re-enable** brings the key back. The engineer chose **Disable**, so the key is recoverable, with one condition: a key can't be re-enabled while **Allow creating new API keys** is turned off.

That setting covers the whole organization, and an organization admin controls it on the Console's Security page (`platform.claude.com/settings/security`). Once the admin turns it on again, **Re-enable** is possible. Had the engineer clicked **Delete**, no setting would have restored the key.